**Effort on the Claude API**

Effort is a per-request setting on the Claude API, passed as the `effort` key inside `output_config`. The Claude Cookbook's latency optimization notebook treats it as one of its latency levers and tries three levels: `"low"`, `"medium"` and `"high"`. Claude Opus 5.5 defaults to medium, and the notebook's baseline is Opus 5.5 at that level. With the Anthropic Python SDK, the request parameters look like this:

```python
EFFORTS = ("low", "medium", "high")
kw = {"model": "claude-opus-5-5", "output_config": {"effort": "medium"}}
```